On a Free, Pro, Max, or Ultra plan, every other user counts as being outside one's organization. So if another person wrote even part of an artifact that a user on those plans installs as a desktop app, Claude generally won't let it ask to run programs and modify files freely. The same holds on any plan for outside authors, and for apps whose maker Claude can't confirm. The permission withheld is full access, part of the beta Install as app feature in Claude Desktop.